**Review rules in `docs/` that never get applied**

Suppose a team keeps its review rules in `docs/review-rules.md` and adds `@docs/review-rules.md` to its root `REVIEW.md`, yet pull request reviews ignore those rules. The cause is the file's location. Code Review in Claude Code doesn't include paths into subdirectories, with skill files (`.claude/skills/<folder>/SKILL.md`) as the only exception. Moving the file to the repository root, next to `REVIEW.md`, and writing `@review-rules.md` satisfies the location rule. The review must also be reading `REVIEW.md` from a protected branch.